`getPrompt()`, `listTools()` and `readResource()` are the Model Context Protocol (MCP) client calls that feed the Anthropic TypeScript SDK's beta MCP helpers, and each has its own partner. The messages from `getPrompt()` pass through `mcpMessages()` into `anthropic.beta.messages.create()`. The tools from `listTools()` pass through `mcpTools()` into `anthropic.beta.messages.toolRunner()`. The result of `readResource()` has two options: `mcpResourceToContent()` makes it message content, and `mcpResourceToFile()` prepares it for `anthropic.files.upload()`. With `mcpClient` as a connected MCP client, the prompt pairing reads:

```typescript
const { messages } = await mcpClient.getPrompt({ name: "my-prompt" });
const response = await anthropic.beta.messages.create({
  model: "claude-opus-5-6",
  max_tokens: 1024,
  messages: mcpMessages(messages)
});
```